**Limited testing versus production**

Limited testing of a prompt can give a misleading impression of how solid it is. After a prompt for a Claude API application is deployed to production, users interact with it in ways the developer never anticipated. A prompt that looked dependable across a small number of trials can quickly break down once it faces the full variety of real-world inputs.